**Side-by-side reference: one authorization server route, two MCP tunnel deployments**

A Claude Enterprise MCP tunnel runs on Helm or Docker Compose, and routing an OAuth authorization server through it touches different files in each. Start with a running tunnel whose configuration you can edit and that already routes to the MCP server. The full sign-in setup also takes an Owner or Primary Owner to add the connector, and the authorization server's metadata (usually `/.well-known/oauth-authorization-server` or `/.well-known/openid-configuration`).

| Item | Helm, Argo CD or `kubectl apply` | Docker Compose |
| --- | --- | --- |
| Route | `gateway.config.routes` in chart values | `routes` in `config/mcp-proxy.yaml` |
| Route name | No second entry | `- name: auth` under `servers` in `config/tunnel-client.yaml` |
| Proxy settings | Under `gateway.config` | `config/mcp-proxy.yaml` |

A dot in a setting's name means a nested key. On Docker Compose, for a certificate from a public certificate authority (CA) or one added to the proxy's image:

```yaml
routes:
  docs: http://docs-mcp.example.corp:8080
  auth: https://sso.example.corp:8443
upstream:
  tls:
    include_system_cas: true
```

Any other private CA goes in a bundle mounted in the proxy's container and named by `upstream.tls.ca_file`, alongside the CAs already there. Routes share these settings, so reuse an existing `upstream` key and preserve what other servers need.

The Helm chart has one extra step when its egress policy is on: add the server to the top-level `networkPolicy.egress.mcpServers`. If that list is empty, include your other servers, since the first entry ends the default rule allowing all pods in the release's namespace.

In both deployments, a route exposes each path on its internal host and port to Claude and to any process that can reach the proxy, so prefer an address serving only OAuth endpoints. Make and apply the change on every cluster or host running the stack, with Argo CD's automated sync turned off.